**`429` and `Retry-After` from the Claude for Government gateway**

A `429` status with `Retry-After` is how the Claude for Government gateway answers chat and token-count requests when too many very large requests are in progress. Release 2026.11.06.1 introduced this response and marked it as a breaking change. Claude Code retries on its own when it receives the response.